**Picking a name for a new Tres Finance ERP rule**

No two ERP rules in the same Tres Finance integration may share a name. Beyond uniqueness, a new name should fit the organization's habits: some label rules by asset, like `"ETH Inventory"`, others by purpose, like `"Swap Clearing"`, and others by wallet number, like `"21"`. Claude looks for such a convention in `existing_rules.txt` and falls back to descriptive names if none is present. These naming instructions come from the tres-erp-rule-suggestions skill in the TRES Finance plugin.